**Flashcards: models, platforms and retention for interleaved thinking**

Interleaved thinking on Claude Platform is reasoning that Claude does after a tool returns, before its next call or answer. Cover the back of each card and recall it.

**Front:** Which Fable models support it?
**Back:** `claude-fable-5-2`, `claude-fable-5-1` and `claude-fable-5`.

**Front:** Which Mythos models?
**Back:** `claude-mythos-5-2`, `claude-mythos-5-1`, `claude-mythos-5` and `claude-mythos-preview`.

**Front:** Name the Opus models that interleave without the beta condition.
**Back:** `claude-opus-5-6`, `claude-opus-5-5`, `claude-opus-5`, `claude-opus-4-8`, `claude-opus-4-7` and `claude-opus-4-6`.

**Front:** And the Sonnet models?
**Back:** `claude-sonnet-5-6`, `claude-sonnet-5-5`, `claude-sonnet-5` and `claude-sonnet-4-6`.

**Front:** Two Haiku models are supported. How do they differ?
**Back:** `claude-haiku-5-5` has no special condition. `claude-haiku-4-5-20251001` interleaves only with extended thinking, which is deprecated, and the beta.

**Front:** Which Opus model shares that condition?
**Back:** `claude-opus-4-5-20251101`.

**Front:** Which platform names with Amazon or AWS in them offer the feature, and at what status?
**Back:** Amazon Bedrock, Amazon Bedrock (bedrock-runtime) and Claude Platform on AWS, each stable.

**Front:** What about Google Cloud?
**Back:** Claude Models on Google Cloud offers it as stable in both versions, Anthropic managed and Google managed.

**Front:** Which two platforms complete the list of seven?
**Back:** The Claude API and Microsoft Foundry, both stable.

**Front:** Does changing platform lift the condition on Claude Opus 4.5 and Claude Haiku 4.5?
**Back:** No. On each of the seven, they need the deprecated extended thinking together with the beta.

**Front:** Is interleaved thinking eligible for zero data retention (ZDR)?
**Back:** Yes, it is eligible, with restrictions that apply to Covered Models.